Readers tell a landscape gardener that his blog posts are dense and hard to finish. The blog writing practices in the `content-creation` skill, part of the marketing plugin in Anthropic's anthropics/knowledge-work-plugins repository, give him a list to check a draft against. For broad audiences like his, the skill recommends an 8th-grade reading level, adjusted up when the audience is technical. Paragraphs run 2-4 sentences, a subheading appears every 200-300 words, and bullet points and numbered lists break up the text. Every section includes at least one data point, example or quote. The writing uses active voice, and each section front-loads its key information, meaning the important point comes first. A post written for fellow professionals could sit at a higher reading level under the same guidance.